**`IdentityTokenFile` in the Anthropic Python SDK**

`IdentityTokenFile` supplies an identity token from a file path to `WorkloadIdentityCredentials`, the Python SDK's credentials for Workload Identity Federation. Both are imported from `anthropic`. In an EKS pod, point it at the projected service-account token, for example `/var/run/secrets/anthropic.com/token`. The SDK reads the file and takes care of exchanging and refreshing.

```python
import os

import anthropic
from anthropic import IdentityTokenFile, WorkloadIdentityCredentials

client = anthropic.Anthropic(
    credentials=WorkloadIdentityCredentials(
        identity_token_provider=IdentityTokenFile(
            os.environ["ANTHROPIC_IDENTITY_TOKEN_FILE"]
        ),
        federation_rule_id=os.environ["ANTHROPIC_FEDERATION_RULE_ID"],
        organization_id=os.environ["ANTHROPIC_ORGANIZATION_ID"],
        service_account_id=os.environ["ANTHROPIC_SERVICE_ACCOUNT_ID"],
        workspace_id=os.environ.get("ANTHROPIC_WORKSPACE_ID"),
    ),
)
```